**`blocked_domains` accumulates across a multiagent thread**

`blocked_domains` names hosts that `web_search` or `web_fetch` can never reach. In a multiagent session of Claude Managed Agents (beta, header `managed-agents-2026-04-01`), all `blocked_domains` lists that apply to a thread add together, so a host on any one of them is blocked. Setting this field on an agent listed in `predefined_agents` of `subagents` does not release that agent from the session agent's `allowed_domains`. The listed agent keeps that allow list and loses the hosts that it blocks within it.